**One tool's bug shouldn't discard finished work**

A pet-boarding chain's holiday kennel plan took five minutes to compute and then vanished: in the same turn, a breed-lookup helper threw a `KeyError`, and the Python agent exited. In a loop for async tools on the Messages API, late results (the final output of slow calls first answered as `"running"`) are collected before the new calls are handled. An exception that escapes at that point loses them, along with Claude's current response.

Wrap each call separately, and turn the tool's error into that call's answer:

```python
try:
    first_results.append(first_result(call.name, call.id, call.input))
except Exception as error:
    first_results.append({"type": "tool_result", "tool_use_id": call.id,
                          "content": f"{type(error).__name__}: {error}", "status": "failed"})
```

`first_result` is the function that runs a quick tool or starts a slow one, and this applies to every call except `wait`. The loop goes on to send the failure and the kennel plan together.